**`fast-mode-2026-02-01` on Claude Models on Google Cloud (Google managed)**

The `fast-mode-2026-02-01` beta should not be sent on Claude Models on Google Cloud (Google managed) when you use client-side fallback (the SDK middleware that retries refused requests) or write your own retry. A standard-speed request that includes the beta returns a 400 error there, and the middleware's retry would send the beta again. Fast mode on this platform does not need it.